**There's no spawn script to blame, yet the token is "missing"**

*Single Python process calling `EnvironmentWorker.run()` on a Claude Managed Agents self-hosted environment. Sessions with memory stores fail with `the work item carried no sessions token`. Everyone says to forward a secret, but forward it where?*

That advice applies to setups where a script spawns a separate sandbox and must pass `ANTHROPIC_WORK_SECRET` into it. The message means that the per-session `secret` never reached the worker, and it has a second possible cause: memory on self-hosted environments isn't enabled for your organization. Your worker is in-process, polling and running work in one process. When that kind of worker still logs the message, contact support. Go workers surface the same condition as `ErrSessionMemoryNoToken`.